Yuki's team at a retailer reaches Claude through Claude Platform on AWS. She copied a colleague's command that sends an Anthropic key as a bearer token, but her environment holds AWS credentials instead, and she wants to list skills with those.

On Claude Platform on AWS, the beta List Skills call (`GET /v1/skills`) goes to a regional `aws-external-anthropic` host. The request is signed with AWS SigV4 using her access key and secret, carries the session token, and names the workspace in the `anthropic-workspace-id` header:

```bash
curl https://aws-external-anthropic.$AWS_REGION.api.aws/v1/skills \
    -H 'anthropic-version: 2026-10-21' \
    --aws-sigv4 "aws:amz:$AWS_REGION:aws-external-anthropic" \
    --user "$AWS_ACCESS_KEY_ID:$AWS_SECRET_ACCESS_KEY" \
    -H "x-amz-security-token: $AWS_SESSION_TOKEN" \
    -H "anthropic-workspace-id: $ANTHROPIC_AWS_WORKSPACE_ID"
```

`AWS_REGION` appears twice, once in the hostname and once in the signing string, so Yuki sets it before running the command.